Claude stopped starting deep research by itself in Claude Code as of July 22, 2026. The behavior changed in version 2.1.218, which left manual invocation as the only way to begin such a run. A user on that version who waited for Claude to launch it unprompted would see nothing start until they invoked `/deep-research` themselves.